**Feature areas of Claude Models on Google Cloud (Anthropic managed)**

Claude Models on Google Cloud (Anthropic managed) is the Claude API, run by Anthropic and reached through a Google Cloud project. Its supported features fall into four areas: Messages API features, Claude Managed Agents, Claude Code, and administration and compliance. The offering also has a list of features that aren't supported. A feature that appears neither as supported nor as unsupported is a question for your Anthropic account representative. For the models that support a given feature, read the **Availability** section of that feature's page.